**Q: Which fields and limits does tres-erp-rule-suggestions use for asset classes, financial actions and counterparties?**

A: All three are grouped counts on `subTransaction`, run for the transaction profile of this TRES Finance plugin skill for Claude Code:

- Asset classes: group by `asset.assetClass.name` and `asset.assetClass.verificationStatus`, with `aggregationLimit: 500`.
- Financial actions: group by `type`, with `aggregationLimit: 50`.
- Top counterparties: two separate queries, one grouped by `sender` and one by `recipient`, each with `aggregationLimit: 30`.

The sender query looks like this:

```graphql
query {
  subTransaction(groupBy: ["sender"], aggregations: [{field: id, function: COUNT, alias: "count"}], aggregationLimit: 30)
  { groupedAggregations { groupKey results { alias value } } }
}
```

The recipient query is identical apart from `groupBy: ["recipient"]`.